**Questions and answers on tool configs returned by `anthropic_beta_agents`**

`anthropic_beta_agents` is a data source of the Anthropic Terraform provider (`anthropics/anthropic`), beta pre-release software for managing an Anthropic organization and Claude Managed Agents resources as code. The agents that it fetches are in `items`, and these answers concern the entries under `items.tools.agent_toolset_20260401.configs`.

*What does the data source report about the `read` tool?*
It reports two things: `enabled`, a Boolean, and `permission_policy`, an Attributes block giving the permission policy for tool execution.

*Do `glob` and `grep` differ from `read`?*
They do not differ in schema. All three entries expose that same pair of attributes.

*Can these attributes be set through the data source?*
No. Both `enabled` and `permission_policy` are read-only there.

*What is inside `permission_policy` for those three tools?*
The block has three read-only nested attributes, shown here for `glob`:

```
items.tools.agent_toolset_20260401.configs.glob.permission_policy.always_allow
items.tools.agent_toolset_20260401.configs.glob.permission_policy.always_ask
items.tools.agent_toolset_20260401.configs.glob.permission_policy.auto
```

None of the three has any fields listed in the schema.

*Which attribute shows where the `web_fetch` tool may get its URLs?*
That is `url_sources`, a read-only attribute of the `web_fetch` config. It states which sources contribute URLs that the tool may fetch. The `glob`, `grep` and `read` configs have no such attribute.

*In what form does `url_sources` appear?*
The data source always gives it in the object form.

*What does a null `url_sources` mean?*
The attribute is null when it has not been set, and in that case every source is allowed.